# How the Zoom Team Chat chatbot example routes a webhook

A webhook is an HTTP request that Zoom sends to an app when an event happens. The chatbot setup example in the Zoom plugin's team-chat skill (`partner-built/zoom-plugin` in the GitHub repository anthropics/knowledge-work-plugins) receives these requests in one function, `handleWebhook`, defined in `routes/webhook.js`.

The function checks authenticity before anything else. It calls `verifyZoomWebhookSignature(req)`, and only afterward unpacks the body and branches on the event name:

```javascript
verifyZoomWebhookSignature(req);

const { event, payload } = req.body;

switch (event) {
  case 'endpoint.url_validation':
    return handleUrlValidation(req, res);
```

Five event types have their own case. `endpoint.url_validation` is Zoom's check of the endpoint URL. `bot_installed` and `app_deauthorized` mark the bot being installed and uninstalled, and each logs `payload.accountId` and returns success. `bot_notification` arrives for a slash command or direct message, and `interactive_message_actions` arrives for a button click. An event outside this list is logged as unsupported, yet it still receives HTTP 200 with `{ success: true }`.

URL validation needs a computed answer. The handler reads `plainToken` from `req.body.payload`, hashes it with HMAC-SHA256 keyed by `ZOOM_VERIFICATION_TOKEN`, and sends both values back with status 200:

```javascript
const encryptedToken = crypto
  .createHmac('sha256', process.env.ZOOM_VERIFICATION_TOKEN)
  .update(plainToken)
  .digest('hex');

return res.status(200).json({
  plainToken,
  encryptedToken
});
```

The whole routine sits inside a try/catch that sorts failures into two groups. When the caught error's message includes the word "signature", the response is HTTP 401 with `{ error: 'Invalid webhook signature' }`. Every other error produces HTTP 500 with the error's own message in the body.